Cents, not dollars, are the unit for limiting spend on a Claude Managed Agents (beta) session: "500" allows $5, and $20 is written "2000". The limit matters most for agents that can launch phased background runs, because token use adds up across every agent in a run. That capability is dynamic workflows, `workflows: {"type": "enabled"}` on the `multiagent_20261001` type (not on Amazon Bedrock), and the safeguard to set whenever it is on is the session budget.